**Injected text was cut from a conversation: what about the reasoning?**

Having the Claude API drop invalid reasoning with `"drop_block"` does not touch what you stored, so thinking tied to removed injected text, secrets or personal data would remain in the saved history. Delete it yourself: start at the block named in the 400 error, take out all `thinking` and `redacted_thinking` blocks after it, and never put them back. Histories with `role: "system"` messages or back-to-back same-role messages need all such blocks stripped. This manual removal also covers cases where thinking is off or the setting cannot be sent.